**Why Git on `PATH` can still go unfound by Claude Code**

To avoid executing a file that a project dropped into its own tree, Claude Code on Windows distrusts certain `git` locations when it searches `PATH` for Git Bash. It passes over a `git` in the launch folder itself, and one in a subfolder when the path includes `node_modules` or a virtual-environment directory like `env` or `.venv`. A legitimate installation can be caught by this: start Claude Code in `C:\dev\env\myproject` and the Git at `C:\dev\env\myproject\Git` is ignored. Naming that installation explicitly in `CLAUDE_CODE_GIT_BASH_PATH` is the way to use it.